A security engineer at a hotel group builds a login dashboard with one tab per brand. Each brand is a linked organization under a single parent organization, and she has been matching member lists by hand to decide which tab a sign-in belongs on.

The Compliance API Activity Feed (`GET /v1/compliance/activities`) already does part of that sorting. It records sign-ins, sign-outs, and some setting changes once for the parent organization, then adds a copy for every linked organization the activity applies to. She can fill a brand's tab by calling the feed with a key restricted to that brand's organization.

A copy is a separate entry. Its `id` differs from the original's, and its `organization_id` names the organization that received it, so she can place each row by that field.